**Example: a project planned for `us-east-1` and its EFS storage**

A platform intends to create Example Co's Amazon Bedrock project in `us-east-1` and offer it Enterprise Frontier Safeguards (EFS). That plan fixes the location of the storage: the S3 bucket and KMS key are created in `us-east-1` as well, no matter which of the two companies holds them. The holder also reviews Safety Cases and needs to notice every one, which is the reason to configure S3 event notifications on two prefixes, `review-cases/` and `review-notices/`.